**How to set up and run the `agents` quickstart from anthropics/claude-quickstarts**

The `agents` project in Anthropic's Claude Quickstarts repository is a small educational implementation of LLM agents on the Claude API. These steps lead from its requirements to a first response.

**1. Check the requirements.** The project needs Python 3.10+, version 2.0 or later of the `anthropic` Python library, and version 2.0 or later of the `mcp` Python library.

**2. Provide an API key.** A Claude API key is required, and it must be set as the `ANTHROPIC_API_KEY` environment variable.

**3. Install the libraries.**

```bash
pip install "anthropic>=2.0.0,<3" "mcp>=2.0"
```

This command accepts `anthropic` from 2.0.0 up to, but not including, version 3. For `mcp` it sets only a lower bound of 2.0.

**4. Create the agent.** Import the class with `from agents.agent import Agent`, then pass it a name, a system prompt, a list of tools and a list of MCP servers.

```python
from agents.agent import Agent
from agents.tools.think import ThinkTool

agent = Agent(
    name="MyAgent",
    system="You are a helpful assistant.",
    tools=[ThinkTool()],
    mcp_servers=[
        {
            "type": "stdio",
            "command": "python",
            "args": ["-m", "mcp_server"],
        },
    ]
)
```

Every item in `mcp_servers` is a dictionary that describes one server. The one shown here, taken from the project's README, configures a stdio server with the command `python` and the arguments `["-m", "mcp_server"]`.

**5. Run it.** Call `run` with the user's prompt as a string and keep the result.

```python
response = agent.run("What should I consider when buying a new laptop?")
```